**If I POST only my new range to Claude's IP allowlist endpoint, it gets appended, right? And I assume the API would refuse anything that cuts off our users.**

Both assumptions are wrong. In the beta IP allowlist Admin API, `POST /v1/organizations/ip_allowlist` overwrites the entire list. Whatever you omit from `ip_ranges` is removed, so a single request can block your users and your other systems.

The safety check is narrow. The API verifies only that the new list still includes the address your request comes from, and it does so only while the allowlist is on. It doesn't protect offices or servers at other addresses. Fetch the current list first, merge your addition into it, and send the full result along with the `ip_ranges_version` you read.